**DCR, CIMD and pre-registered clients for Claude connectors**

Dynamic client registration (DCR), Client ID Metadata Documents (CIMD) and a pre-registered client are the three ways Claude can get an OAuth client identity for an MCP (Model Context Protocol) connector. DCR follows RFC 7591 and is advertised by a `registration_endpoint` in the authorization server metadata. CIMD is advertised with this entry:

```
"client_id_metadata_document_supported": true
```

One of the three is enough. With none of them, Claude has no client identity and OAuth discovery fails.